Each client project at Olu's architecture practice has its own Slack room. One of them seems to take its Claude guidance from another room above it, and Olu wants to know which one.

In the Anthropic Terraform provider, currently a public beta, the `anthropic_beta_claude_tag_slack_channels` data source reports this through `sources`, which gives the settings level that each Claude Tag setting comes from. One level is `slack_parent_channel`. Under `items.sources.instructions`, `items.sources.model` and `items.sources.reply_mode` alike, it has a single read-only string, `slack_channel_id`, which is the parent channel's identifier and starts with `slch_`.

```
items.sources.instructions.slack_parent_channel.slack_channel_id
items.sources.model.slack_parent_channel.slack_channel_id
items.sources.reply_mode.slack_parent_channel.slack_channel_id
```

Olu sets `include_inherited = true`, because otherwise `settings` holds only what each channel itself stores. He then reads the first path. The field is named `slack_channel_id`, but at this level it points to the parent, not to the project room.